Kenji's ceramics store runs on a platform whose product identifiers are full of slashes and colons. Before connecting an assistant, he asks his contractor whether they must build a translation table to shorter numbers, and how cart writes should be keyed given that the platform filters out duplicates.

No table is needed in code generated by `/scaffold-commerce-agent`, the scaffolding command of the commerce-builder plugin in the anthropics/commerce-agents repository. Ids there are opaque strings passed through unchanged. A platform's global ids, which may contain `/` or `:`, therefore serve directly as product, listing, variant, and change ids.

For Kenji's second question, the command has a separate rule. A write that the platform deduplicates takes an idempotency key, a value that lets the platform recognize a repeated request. The key is derived from the session id and a hash of the cart lines.